Drawing the architecture diagram for a crop-planning app, an engineer labels every outside service with the company that runs it. Parts of the app live on AWS and parts on Google Cloud, and she is unsure which name belongs beside each route to Claude.

The operator differs among Claude's cloud offerings, so the cloud's name does not settle the label. Amazon Bedrock is operated by AWS, inside the AWS security boundary. Claude Platform on AWS is operated by Anthropic, even though AWS appears in its name and billing goes through AWS Marketplace. Claude Models on Google Cloud is operated by Anthropic or Google, and is billed through Google Cloud. Her diagram therefore shows AWS beside Amazon Bedrock and Anthropic beside Claude Platform on AWS. The Google Cloud route has two possible operators, so she needs to confirm which one applies to her setup.